`output_config` cannot be called on a beta user or assistant message in v2 of the Claude API Ruby SDK (API version `2026-10-21`), and neither can `clear_at`. Earlier versions returned `nil` for these calls, whereas v2 raises a `NoMethodError`. The reason is that `BetaSystemMessageParam`, the class for beta system messages, is the only message class with those two attributes.